**Why Ctrl+S doesn't stash in agent view**

Pressing Ctrl+S in Claude Code's agent view (`claude agents`) changes the session grouping, and the default `chat:stash` action does not fire. The cause is a rule about overlapping keys. If a keystroke is bound in the `Chat` or `Global` context and also in the context for agent view, the first two are ignored for as long as agent view is open. That winning context is named `Agents`, requires Claude Code v2.1.257 or later, and binds Ctrl+S to `agents:switchView` by default.